Every Monday, a marketing agency's scheduled job pushes a fixed list of add-ons from a spreadsheet. Every Monday, an account manager finds that something she set up on Friday has vanished.

The job uses Update Bundle Plugins in the Claude Tag API (beta, available only to Claude Enterprise organizations). That request removes every plugin left out of the list for a Bundle, the instructions and access attached to Slack channels. A removed plugin can't always be added back.

The list can change between requests. A person can edit it in claude.ai, and read-only mode doesn't prevent that. Connecting a credential can change it too, since for some services claude.ai then adds Anthropic's plugin for that service.

The fix is to call Get Bundle Plugins first, merge in the plugins added since the job's last request, and send the combined `plugin_ids`.